**Worked example: one briefing for Claude Fable 5 and Claude Mythos 5**

An engineer at a security company that is verified through the Cyber Verification Program has to brief colleagues on two models: Claude Fable 5 and Claude Mythos 5. Claude Mythos 5 is offered separately for defensive cybersecurity workflows, and only organizations verified through Anthropic's verification programs can use it. The briefing needs a cost estimate and a safety reference.

**Cost.** Claude Mythos 5 shares Claude Fable 5's specifications and pricing, so one calculation serves both. The sample workload is 20 million input tokens and 4 million output tokens, with no prompt caching.

- Input: 20 × $10 per million tokens = $200
- Output: 4 × $50 per million tokens = $200
- Total: $400

The Batch API takes 50% off input and output, so the same tokens sent as batch requests come to $200. To confirm the batch discount, or to extend the estimate with prompt caching rates, the engineer turns to the full price list on the Claude Platform Pricing page, platform.claude.com/docs/en/about-claude/pricing. Cache read prices vary by model; on Claude Fable 5 the rate is $1 per million tokens.

**Safety.** Here too a single reference is enough. Both models are covered by the same system card, found at anthropic.com/claude-fable-5-mythos-5-system-card. A system card is the document in which Anthropic sets out safety evaluations and deployment decisions, and this one does so for Claude Fable 5 and Claude Mythos 5 together.

The finished briefing cites two links: the Pricing page for the numbers and the joint system card for evaluations and deployment decisions.